**MCP calls succeed, then my session freezes. Is it my prompt?** *This is self-hosted Claude Managed Agents. The agent used an MCP tool fine, then all progress stopped and no error arrived.*

Look for a missing worker before changing the prompt. A self-hosted server lets a session start whether or not a worker is available. The session then runs until the first call that needs a worker and stalls there, and no error is reported.

Your successful MCP call fits this pattern: MCP tools and web tools don't need a worker, so they prove nothing about whether one is up. Check that a worker is polling the environment that this session uses, and keep one polling every environment on the server.